**Switching off one action in a kiosk testing rig**

A team tests museum ticket kiosks by letting Claude operate them. Their rig has no way to simulate a middle mouse button, so they wrote a prompt line begging Claude never to try it.

The computer use toolset on the Claude API (`computer_toolset_20260801`) has a direct setting for this. Its `configs` parameter holds settings for individual member tools, meaning the actions such as `middle_click` or `zoom`, keyed by member name. Each member takes two settings. `enabled` defaults to `true` for all 17 members, `zoom` among them. `defer_loading` defaults to `false` and is meant for tool search. Any member left out of `configs` keeps its defaults, so the team lists only the one they want to change:

```json
{
  "type": "computer_toolset_20260801",
  "configs": {
    "middle_click": { "enabled": false }
  }
}
```

The other 16 members remain enabled.